"Signed by Anthropic, so it's ours" is the comment above a `return True` in a wedding photography marketplace's log checker. A reviewer asks what in the signature identifies their organization.

The signature check alone answers a different question. A checkpoint of the Access Transparency transparency log (beta, Compliance API) is trusted after two checks. First, a valid signature by a key in Anthropic's published key fingerprints proves that the checkpoint came from Anthropic's transparency log service. Second, the origin line inside the signed checkpoint binds it to one organization, so it must equal an origin you build yourself:

```text
axt.anthropic.com/<organization UUID>
```

Take the UUID from the Organization page in the Claude Console (`platform.claude.com/settings/organization`). `GET /v1/compliance/transparency_log/keys` also returns an `origin` field, but that field is informational and must not be used for the comparison, because the value must not come from the API being verified.